API key authentication is available in the Claude Platform `ant` CLI alongside the interactive `ant auth login` sign-in. The CLI reads the key from the `ANTHROPIC_API_KEY` environment variable, and keys come from the Claude Console at https://platform.claude.com/keys/api-keys. To override the key for a single run, pass `--api-key-stdin` and pipe the other key to the command.